In Claude Cowork, delegating a multi-step task end to end involves four actions by the person. First comes writing the prompt that describes the task. Next is answering the clarifying questions that Claude asks. While Claude executes its plan, the person steers mid-task. The last action is reviewing the deliverable that Claude has produced.